**Q: We just heard Claude Code can run cloud sessions on our own servers. What exactly is that, and is it safe to point at production right away?**

That feature is self-hosted environments, in public beta on Team and Enterprise plans. You deploy processes called runners inside your own network, and Claude Code cloud sessions run on them. Don't connect production systems on day one. A runner executes arbitrary, model-directed code on your infrastructure for everyone who can dispatch a session to its environment. That group is every member of your Anthropic organization, plus anyone who can start a Claude Tag channel session in a scope an Owner routed there. Harden the deployment first, covering containers, credentials, network egress and filesystem isolation, and connect production systems afterward.